A subscriber who wants to call the Claude API without that usage landing on the subscription bill has an allowance for it on certain plans. Claude Max, Claude Ultra, and Claude Team each include it every month, and Anthropic never charges the usage to the Claude plan. The allowance is called monthly API credits.